Someone uploads an entire archive of meeting transcripts to a note-summarizing app, which forwards all of it to the Claude API in one request. No summary comes back. The request fails with a 400 `invalid_request_error` whose message is "prompt is too long".

That error means the input alone already exceeds the model's context window, the total text the model can reference when responding (up to 1M tokens, depending on the model). Every model returns it in this situation. Lowering `max_tokens` will not help, because the input overflows the window before any output is considered. The input itself has to fit the window of the model being called. To catch oversized archives in advance, the app can estimate token usage with the token counting API before sending the messages to Claude.